**Should I pre-create each store's folder?**

*To be helpful, my provisioning script runs `mkdir /mnt/memory/user-preferences` ahead of time. It's empty, so the self-hosted Claude Managed Agents worker can just fill it, right?*

Remove that step, because it breaks the mount. The worker fails the work item when it finds anything at a memory store's path, and an empty directory counts. Each store's directory is given by `mount_path` (written `mountPath` in Java and PHP, and `MountPath` in C# and Go), for example `/mnt/memory/user-preferences`. The worker makes that directory itself on claiming a session and deletes it once it is done with that session. Your part in this beta feature is only the writable parent, `/mnt/memory`.